A freelance email marketer, Ondřej, has been hired to help a Shoptet store collect more newsletter subscribers. He is looking at the Shoptet Sales & CRO Skills - Automations.app plugin in the Claude marketplace, because two of its ten Shoptet skills' subjects are opt-in capture and lifecycle email. The listing mentions Poptin, and before he recommends anything to his client he wants to know whether the store must also take on Poptin's add-on.

According to the marketplace listing, it does not have to: "Poptin's add-on is optional for relevant signup workflows." The statement ties the add-on to signup workflows where it is relevant and describes it as a choice. Ondřej can therefore tell the store owner that, by the listing's own description, Poptin's add-on is not a requirement for that signup work.